Marisa runs customer service for an online candle shop and already uses Claude for much of her daily work. She is tired of jumping to a separate window every time she wants to check on her support inbox or the automated agent answering it, and she wonders whether she can handle both from the same place.

Her helpdesk is Richpanel, and the Claude marketplace carries a listing called Richpanel AI for exactly this. Its description reads: "Run your Richpanel helpdesk and AI support agent from Claude." The listing provides a Claude connector, a link that gives Claude a set of Richpanel tools to work with. Marisa opens the Richpanel AI page at claude.com/marketplace/plugins/richpanel-ai and selects "Add to Claude", which opens in a new tab. With the connector, she can work on both her Richpanel helpdesk and its AI support agent from Claude.